**Q: How do I make the Python poller for self-hosted Managed Agents non-blocking? Is it `block_ms=0`?**

Pass `block_ms=None`. Numeric values for `block_ms` must fall between 1 and 999, so 0 is out of range. In the Claude Python SDK, the poller that claims work from a self-hosted environment's queue accepts six arguments: `environment_id`, `environment_key`, `drain`, `block_ms`, `reclaim_older_than_ms` and `auto_stop`.

```python
poller = client.beta.environments.work.poller(
    environment_id=environment_id,
    environment_key=environment_key,
    drain=True,
    block_ms=None,
    reclaim_older_than_ms=2000,
    auto_stop=False,
)
```

Here `drain=True` ends iteration once the queue is empty, `reclaim_older_than_ms` picks up items leased to a dead worker, and `auto_stop=False` leaves the stop call to whatever handles the item.